The new memory experience is Claude's improved version of memory from chats. It is available on every plan: Free, Pro, Max, Ultra, Team, and Enterprise. Not every account has it, however, because a small number of users on those plans still use the earlier version, called the legacy memory experience. Seeing Settings > Memory is one sign that an account has the new version.